# Memo to finance: why the ticket-analysis tool runs on Claude Sonnet 5.6

**Subject:** Model tier and rate card

You asked why engineering picked neither the cheapest Claude model nor the most expensive. Base prices are quoted per million tokens (MTok), input first and output second.

| Model | Base price | Comparative latency |
| :-- | :-- | :-- |
| Claude Fable 5.2 | $8 / $40 | Moderate |
| Claude Opus 5.6 | $4 / $20 | Moderate |
| Claude Sonnet 5.6 | $2 / $10 | Fast |
| Claude Haiku 5.5 | From $0.10 / $0.50 | Fastest |

The tool analyzes ticket data, reads screenshots, and calls internal tools. Claude Sonnet 5.6 is built for well-scoped coding, agent, and enterprise workloads, and its typical uses include data analysis, visual understanding, and agentic tool use, along with bug fixes, targeted code generation, and content creation. It is positioned as the best combination of speed and intelligence, at half the base price of Claude Opus 5.6.

Invoices can show more than two rates. Besides $2 input and $10 output, prompt caching adds three: writing to the 5-minute cache costs $2.50 per MTok, writing to the 1-hour cache costs $4, and reading from the cache costs $0.10. Work sent through the Batch API gets a 50% discount on input and output.

Please do not reuse our cache-read percentage when modeling another model. The $0.10 figure is 5% of the base input price, a rate that Claude Sonnet 5.6 shares with Claude Sonnet 5.5, Claude Opus 5.6, and Claude Opus 5.5. Claude Fable 5.2, Fable 5.1, Mythos 5.2, and Mythos 5.1 bill reads at 2.5%, and the remaining models bill them at 10%.